`GET /v1/sessions/{sid}/threads/{tid}/stream` streams the events of one thread in a Claude Managed Agents (beta) multiagent session. A thread is the isolated event stream in which one agent works, so this endpoint follows a single subagent live. The Python SDK call is:

```python
stream = client.beta.sessions.threads.events.stream(thread_id, session_id=session_id)
```

Read events from it until `session.thread_status_idle` arrives, then break out of the loop. That event carries a `stop_reason`, which you check the same way you check the one on the session-level `session.status_idle`.